Joint budgeting of cases and reps means choosing an eval's case count and its rep count (repeated runs of each case) together, at the time the set is sized and not afterward. The two are knobs on the same dial, since raising either one shrinks the same noise. They differ in price: more reps is the cheapest lever, and a paired design makes reps go further, while more cases ranks next in cost. This applies when building an eval to compare Claude API prompts, models or configurations.